Creating the server object in a project that already uses v1 of the MCP (Model Context Protocol) TypeScript SDK takes two values, a name and a version. In the example from Anthropic's mcp-builder Node/TypeScript guide, they are `"service-mcp-server"` and `"1.0.0"`:

```typescript
const server = new McpServer({ name: "service-mcp-server", version: "1.0.0" });
```

Both are passed in a single object to the constructor of the SDK's `McpServer` class. A brand-new server should be built from the v2 guide rather than this v1 pattern.